Picture the onboarding guide prepared for a new team member, stored as a directory with written instructions, reference materials and code that can be executed. Claude can work with such a directory because it operates in a virtual machine with access to a filesystem, and doing so takes it past what a prompt can achieve unaided. This directory is the form that Agent Skills take.